Nine tools make up the toolset of one financial analysis plugin in the Claude marketplace. Five of the names contain the word "run": `run_financial_research`, `is_run_done`, `get_run_result`, `cancel_run` and `list_recent_runs`. Two begin with "continue": `continue_research` and `continue_waiting`. The remaining two are `lookup_company` and `get_workbook_data`. All nine belong to Kepler, the plugin that links a user's Kepler account to Claude for sourced financial analysis and model building.